Paying a premium price in exchange for quicker output became possible for Claude Opus 5.6 on December 21, 2026, for those who use the Anthropic managed version of Claude Models on Google Cloud. One setting in the request makes the trade:

```json
"speed": "fast"
```

The option that this setting turns on is called fast mode.